**Code review: calls to methods that the Anthropic Go SDK does not have**

A pull request for an admin tool built on the Anthropic Go SDK (anthropic-sdk-go) assumed that every beta organization service has create, read, update and delete methods. These lines fail to compile:

```go
org := client.Beta.Organization

// Wrong: none of these three methods exists.
org.ClaudeCode.ManagedSettings.RBACGroups.Update(ctx, groupID, p1)
org.ClaudeTag.SlackWorkspaces.New(ctx, p2)
org.ClaudeTag.Bundles.Delete(ctx, bundleID, p3)
```

**Comment 1.** `RBACGroups`, the service for Claude Code managed settings per RBAC (role-based access control) group, has `Get`, `List`, `Delete` and `Set`. There is no `Update` and no `New`, so switch this line to `Set`. The removal branch later in your change can call `Delete`, which does exist:

```go
var body anthropic.BetaOrganizationClaudeCodeManagedSettingRBACGroupDeleteParams
deleted, err := client.Beta.Organization.ClaudeCode.ManagedSettings.RBACGroups.Delete(ctx, groupID, body)
```

That call sends DELETE /v1/organizations/claude_code/managed_settings/rbac_groups/{rbac_group_id}, and `deleted` is an `*anthropic.BetaDeletedClaudeCodeRBACGroupManagedSettings`.

**Comment 2.** You probably copied this from the `SlackChannels` code. Unlike that service, `SlackWorkspaces` has only `Get`, `Update` and `List`, with no `New` or `Delete`. `Get` (with `anthropic.BetaOrganizationClaudeTagSlackWorkspaceGetParams`) and `Update` (with `anthropic.BetaOrganizationClaudeTagSlackWorkspaceUpdateParams`) both take an `id`. They send GET and POST to /v1/organizations/claude_tag/slack_workspaces/{id} and return `*anthropic.BetaClaudeTagSlackWorkspace`.

**Comment 3.** `Bundles` offers `New`, `Get`, `Update` and `List`, and it lacks `Delete`, so please drop this line. Your creation and listing code is supported. `New` takes `anthropic.BetaOrganizationClaudeTagBundleNewParams`, posts to /v1/organizations/claude_tag/bundles and returns `*anthropic.BetaClaudeTagBundle`. `List` takes `anthropic.BetaOrganizationClaudeTagBundleListParams`, sends GET to that path and returns `*pagination.PageCursor[anthropic.BetaClaudeTagBundle]`.